**Why would `thinking` reject a raw JSON value? I'm using the Anthropic Java SDK and other fields took one without complaint.**

`thinking` belongs to a short list of exceptions. Passing a `JsonValue` (the SDK's class for arbitrary JSON) to a builder method normally lets you give a documented body parameter an undocumented or unsupported value. On a Messages request, however, the SDK itself reads three things before sending: `model`, `maxTokens`, and a non-null `thinking` value. Overriding any of them with a `JsonValue` doesn't work, and both `create()` and `createStreaming()` throw an `AnthropicInvalidDataException`.

Other parameters, such as `stopSequences`, accept the override. For `model`, use a constant such as `Model.CLAUDE_OPUS_5_6`, or call `of()` on `Model` when the value has no constant.